**Could someone show me the finished OCSF shape for a person who triggered a Security posture activity in the Claude Compliance API?**

For a `user_actor`, the OCSF (Open Cybersecurity Schema Framework) 1.6.0 mapping produces this, with sample values:

```json
{
  "metadata": { "profiles": ["host"] },
  "actor": {
    "user": { "uid": "user_01TuVwXyZaBcDeFgH2JkLmN4", "email_addr": "admin@example.com" }
  },
  "src_endpoint": { "ip": "192.0.2.34" },
  "http_request": { "user_agent": "ExampleBrowser/1.0" }
}
```

`host` is a profile, an optional attribute set, and it is the one that carries `actor`, so add it to `metadata.profiles`. `actor.user_id` becomes `actor.user.uid` and `actor.email_address` becomes `actor.user.email_addr`. The other two fields leave the `actor` object: `actor.ip_address` goes to `src_endpoint.ip`, and `actor.user_agent` goes to `http_request.user_agent`. All four mappings apply to `user_actor` only.